**Running Claude Code in the cloud without starting each session by hand**

*I keep opening claude.ai/code to kick off the same job manually. Is there a Claude Code feature that triggers cloud work automatically?*

Yes, cloud scheduled tasks fit that need. Despite the name, a schedule is only one of three ways they automate work:

* on a schedule
* via an API call
* in response to GitHub events

A recurring job can therefore run on a timetable, while other work can be started by a system that calls the API or by activity on GitHub. If a run of a cloud scheduled task fails to start because of a setup script error, fix the cause and click **Run now** on the task's detail page.